**Twenty new cases appear after sign-off**

Imagine that a budget for evaluating a Claude app was accepted, and then twenty more inputs join the set. The accepted figure no longer describes the run, so a new estimate goes back for approval. Raising or lowering the repetitions per case has the same effect, because the run must match the case count and rep count in the accepted formula. A second update comes at the end: wherever the projection was noted, it is overwritten once the full run finishes with the measured cost.